A developer building a travel-itinerary service only needs Claude's finished plan, after all the flight and hotel lookups are done. Worried that an automatic loop would hide which message is the last one, she begins writing her own stop checks.

The tool runner in the Claude API SDKs (beta; Python, TypeScript, Java, Go, Ruby, PHP and C#) already settles this. It calls the API, executes tool functions and returns results to Claude. Iteration ends when Claude stops calling tools, and the last message yielded is the final response. Keeping the latest message while iterating leaves her holding the itinerary when the loop exits.

Since she has no use for the intermediate turns, a one-shot variant is shorter. Most SDKs offer one, under names such as `runner.until_done()`, `runner.runUntilDone()` or `RunToCompletion()`. Detecting the final turn is easier with the runner than in hand-written code.